**Why not delete a poisoned tool result outright?**

Every tool call Claude makes, a `tool_use` block, needs an answering result in the Claude API conversation. When a file or other tool output turns out to carry injected instructions, the fix is therefore to swap the text for a brief note such as "Removed." and keep the `tool_result` block. Two follow-ups remain. Inspect the tool calls made after the injection, because it might already have been acted on, and undo them where necessary. With preserved thinking models like Claude Sonnet 5.6, also remove later thinking blocks, which can repeat the text.